A crossword-construction app lets editors nudge a paused puzzle run forward in five-cent steps. The code adds five cents to the old limit, and the update is sometimes refused with a 400.

When a Claude Managed Agents session pauses at its session budget, its consumed list cost (spend at public list rates) usually sits a fraction past the old cap, because the model request that crosses the cap completes. A new cap must be strictly greater than the consumed amount. If the old `max_list_cost` was `"200"` ($2.00, as amounts are in cents) and the session consumed $2.07, then `"205"` is too low.

The fix is to start from the session's reported `usage.list_cost` and add the step to that, giving `"212"` in this case. The old `max_list_cost` is the wrong base. After the change is accepted, the paused work resumes automatically.